**Can I store the enrollment token and rebuild the portal URL myself?**

*The link from the Claude API's `POST /v1/user_profiles/{id}/action_urls` looks simple. I'd like to pull out the token and assemble the Verification Portal URL in my frontend.*

Don't. The URL's format can change, so neither parse it nor construct one. Pass it along exactly as returned. The response to an enrollment link request, which lets an end customer link their user profile to their Anthropic organization, has three fields:

```json
{
  "type": "user_profile_action_url",
  "url": "https://portal.anthropic.com/enroll?enrollment_token=...",
  "expires_at": "2026-03-15T11:00:00Z"
}
```

`type` is `"user_profile_action_url"`, `url` is the link itself, and `expires_at` is the timestamp at which it stops working.